**Minimal Python for dynamic workflows on a Claude Managed Agent, please.**

Enable them in the agent's `multiagent` field, then put a budget on the session, since every agent in a workflow run uses tokens:

```python
agent = client.beta.agents.create(
    name="Document reviewer",
    model="claude-opus-5-6",
    system="For a large set of documents, start a workflow run that reviews them in parallel.",
    multiagent={"type": "multiagent_20261001", "workflows": {"type": "enabled"}},
)

session = client.beta.sessions.create(
    agent=agent.id, environment_id=env.id,
    budget={"type": "limit", "max_list_cost": {"amount": "2500", "currency": "USD"}},
)
```

The amount is in cents, so `"2500"` is $25. A workflow run is the server's background execution of a multi-agent program that the agent writes. Managed Agents is in beta, and Amazon Bedrock doesn't accept the `multiagent_20261001` type. Despite the shared name, this setting has nothing to do with Claude Code's own dynamic workflows, its `Workflow` tool.